**Why a workspace or channel is on New after you enable it**

A Slack workspace or channel moves to the **New** Claude Tag version as soon as an admin turns on its own switch, either **Enable Claude Tag in this workspace** or **Enable Claude Tag in this channel**. To hand the decision back to its parent, look just below that switch on the page's **General** tab and click **Use inherited setting**. The switch appears for Enterprise organizations and for Team organizations that have per-workspace and per-channel controls.